Every time a customer submits a repair request, the office manager at a plumbing firm sorts it by hand: urgent jobs go one way, routine ones another. She wants that sorting to happen on its own, but she doesn't want to switch it on and discover mistakes on real jobs.

The Softr connector for Claude lets Claude build multi-step automations, called workflows in Softr, the AI app builder. A workflow combines triggers, actions and branching logic, so a new request could start it and a branch could split urgent from routine. Claude can test each step against real data before anything goes out, and publish the workflow when it works. She describes the rules, has Claude test the steps on her existing requests, and has it published once the results are right.